An application written as async Python needs a Claude API client that is itself asynchronous. The Anthropic Python SDK includes one next to its regular client, `anthropic.Anthropic()`, so `pip install anthropic` and `import anthropic` are enough to reach it. To create it, put the prefix `Async` in front of the class name, which gives `anthropic.AsyncAnthropic()`:

```python
async_client = anthropic.AsyncAnthropic()
```